**Matching your infrastructure to a tunnel deployment tool**

Where the stack will run decides how you install an MCP tunnel on Claude Platform (research preview), the link from a workspace to private Model Context Protocol servers. A Kubernetes cluster calls for the Anthropic Helm chart. One VM, or a local test, calls for Docker Compose. Someone new to tunnels who wants one working locally as directly as possible, ahead of any production setup, should follow the MCP tunnels quickstart, which runs a sample MCP server with Docker Compose.